# How to investigate a package or script problem with an EDR sensor in Claude's VM

Use these steps when Claude Desktop sends your OpenTelemetry collector a `lam_vm_edr_extension_install_failed` event for the endpoint detection and response (EDR) sensor you install in Claude's virtual machine (VM), and the trouble seems to lie in the package.

1. **Read `edr_outcome_kind`.** It separates a package the VM rejected from a problem with running the script.

2. **For `refused_guest`, look at the package and signature.** The VM declined, so the script did not run. Reasons you commonly see are `signature_file_missing`, `signature_invalid`, `signature_expired`, `vendor_unknown` and `script_missing`. Check the package and its signature with your vendor.

3. **For `script_failed`, look at the script's run.** Either the script ran and failed, or the VM was unable to start it or lost track of it. The usual reasons are `script_exit_nonzero`, `script_timeout`, `script_signaled`, `script_not_started` and `script_outcome_unknown`. With `script_exit_nonzero` or `script_not_started`, `exit_code` gives the script's exit code.

4. **Collect the package attributes.** Failed and completed events alike can include `edr_package_sha256` (the SHA-256 of the VM's copy), `edr_vendor_id` (the signer the VM names), `edr_vendor_verified` (whether the VM says a signature check stands behind that name) and `edr_root_kind` (which key list matched, `production` or `test`). The VM reports these values itself.

5. **Check earlier successes for the expiry time.** The `lam_vm_edr_extension_install_completed` event carries `edr_signature_expires_epoch_s`, the moment in Unix seconds when the VM says the signature expires.